Guessing was the method at a garden-centre chain: the developer's Ruby script submitted plant-care tips to Claude in bulk, paused for a fixed two hours, then tried to read the output whether or not it was ready.

A fixed pause can't be trusted, because a Message Batch (many Claude API requests sent as one submission) can take up to 24 hours. The script can ask for the batch's state instead. In the Claude Ruby SDK, `client.messages.batches.retrieve` fetches the batch by ID, and its `processing_status` becomes `:ended` when processing is over:

```ruby
sleep 60 until client.messages.batches.retrieve(batch.id).processing_status == :ended
```

This line checks the status, sleeps 60 seconds if the batch hasn't ended, and checks again. The status is a Symbol; writing `"ended"` as a string would never match. After the loop exits, `client.messages.batches.results_streaming(batch.id)` supplies the results.